**Q: We turned on a workspace spend limit last month and our cost per job on Claude Platform hasn't moved at all. Did we configure it wrong?**

Probably not. A workspace spend limit was never going to change that number, and neither would a Managed Agents session budget. Both are backstops: they cap how much damage a bad run or a bad month can do, but each task costs what it cost before.

The control that lowers cost per task is the task budget. Claude sees that token budget and paces its work against it, which is where the saving comes from. It is a tradeoff, paid for in pass rate, so test it on your eval. Task budgets are in beta and are not available on every current Claude model.